An invoice-parsing service for small bookkeeping firms has a trick for getting tidy output: it writes the first characters of Claude's answer itself and lets the model carry on from there. On the first run against Claude Opus 5.6 (`claude-opus-5-6`), the request comes back with a 400 error and no parsed invoice.

That trick is called prefill, and it belongs to a group of request settings that can return a 400 error on Claude Opus 5.6. Forced tool use, where the request obliges the model to call a tool, is another. Sampling parameters, the settings that adjust how output is sampled, are a third. These three are examples and not a complete list, so the developer should inspect each of them in the failing request, then compare the remaining settings with the request requirements at https://platform.claude.com/docs/en/models/opus-5-6/migration-guide#request-requirements.